**What does Glean's structured error JSON look like, and when do I get it?**

Real Glean's structured error body is an object called `ErrorInfo`. According to the Glean API reference in the enterprise-search skill, part of Anthropic's claude-tag-plugins repository, it comes back from the `/search` endpoint with two statuses: `403`, when the credential is not configured or lacks access, and `422`, when the query is invalid. Its shape is:

```json
{"errorMessages": [{"source": "...", "errorMessage": "..."}]}
```

The top-level key `errorMessages` holds an array, and each entry in that array has a `source` field and an `errorMessage` field.